# Help desk reply: "My session exists, but the console doesn't list it"

**Ticket.** "I started a session on our self-hosted Claude Managed Agents quickstart stack with the Python SDK. I got a `sesn_` ID back, yet I see nothing under **Sessions** in the server's browser console. I'm about to restart the stack with `docker compose` from the same shell."

**Reply.** Hold off on that restart, because what you describe is expected behavior.

Your script authenticated with the server API key. On a self-hosted server, that key takes the place of a Claude API key, and on the quickstart stack it is the `CMA_SERVER__API_KEY` entry that you exported from `.env` into `ANTHROPIC_API_KEY`. Sessions started with that key are shown only to administrators. An administrator can select **Sessions** and then open yours.

To follow the session in your terminal, use the shell where you exported the variables and pass it the session ID:

```bash
ant beta:sessions connect sesn_011CZkZAtmR3yMPDzynEDxu7
```

The command also displays the session's status. That matters before a follow-up message. If your script stops reading when a turn ends, wait for idle first. Otherwise the close of the turn that is still running may stop the script before your answer arrives.

Finally, keep `docker compose` out of that shell. It reads `ANTHROPIC_BASE_URL` and `ANTHROPIC_API_KEY`, the same variables that now point at your server, and Claude Code reads them as well. Reserve the terminal for this server, where every `ant` command, `ant beta:agents list` included, goes to it. Run the other two programs somewhere else.